`prompts/canopy/BUILD_PLAN.md` is the specification for Canopy, a JIRA-like project management application, in Anthropic's archived `riv2025-long-horizon-coding-agent-demo` repository (built for the AWS re:Invent 2025 demo and no longer maintained). It hands the coding agent exact Zod schemas, which define the API contract, and requires the agent to write them in `shared/src/schemas/` as its first coding step, Phase 1. Definitions are given for seven files:

```
common.ts
project.ts
issue.ts
sprint.ts
board.ts
comment.ts
search.ts
```